A Zoom General App is the app type used to set up Realtime Media Streams (RTMS) for meetings and webinars. The RTMS quickstart in the Zoom plugin for Claude gives the steps: go to marketplace.zoom.us, click Develop → Build App, and choose General App → User-Managed. Next, open Features → Access and turn on Enable Event Subscription. Under Add Events, a search for "rtms" finds the events to select: `meeting.rtms_started` and `meeting.rtms_stopped`, along with `webinar.rtms_started` and `webinar.rtms_stopped` if webinars are used.